The Data Integrity Requirements in Anthropic's warehouse skill skeleton, an outline of its main warehouse skill for Claude published June 3, 2026, come as a NEVER list and an ALWAYS list. Claude must never make up data or columns, and never make speculative assertions beyond what the data shows. It must always use safe division, flag limitations, and differentiate observations ("data shows X") from interpretations ("this suggests Y").